**Where can Claude Sonnet 4.6 serve as an advisor?**

`claude-sonnet-4-6` is accepted as advisor (the guiding model named in the definition of the Claude API's beta advisor tool) by only two executors, meaning top-level request models. Those two have the broadest options of any executor, seventeen in all:

- Mythos: `claude-mythos-5-2`, `claude-mythos-5-1`, `claude-mythos-5`
- Fable: `claude-fable-5-2`, `claude-fable-5-1`, `claude-fable-5`
- Opus: `claude-opus-5-6`, `claude-opus-5-5`, `claude-opus-5`, `claude-opus-4-8`, `claude-opus-4-7`, `claude-opus-4-6`
- Sonnet: `claude-sonnet-5-6`, `claude-sonnet-5-5`, `claude-sonnet-5`, `claude-sonnet-4-6`
- Haiku: `claude-haiku-5-5`

The executors in question are `claude-haiku-4-5` and `claude-sonnet-4-6` itself.